A physics graduate student has a draft paper that his co-author sent as a link to a zipped project. He needs a PDF to read, and he wants to know whether anyone will look at the result before it reaches him.

The marketplace listing for the LaTeX to PDF plugin describes how Claude handles this. There are two ways to start: Claude writes the LaTeX (the typesetting markup kept in .tex files) itself, or it takes the user's .tex file or zipped project from a link. The student's case is the second, so he gives Claude the link. According to the listing, Claude then compiles the project, checks the first page and the warnings, and gives him the PDF. The check that the listing describes covers the first page and the warnings. Had he started with no files, Claude would have written the LaTeX first.